An architecture firm's software team runs a home-made file store that accepts drawings only in pieces, spread over several requests. Ines, who looks after it, has been asked whether it can sit behind their MCP connector so that Claude can send drawings in and fetch rendered plans out.

File transfers for Claude connectors (an experimental feature) handle both directions, and each direction asks something of the storage. For uploads, where a tool receives a user's file from Claude, the storage must accept a whole file in one `PUT` or `POST` request. For downloads, where a tool returns a file to Claude, the storage must serve the file to a `GET` request, in byte ranges if it can.

The piece-by-piece intake fails the upload rule, so Ines needs an endpoint that takes each drawing in a single request.